**Reading a service, group ID or seat tier from a spend limit row**

Three read-only strings on an effective spend limit row in Anthropic's Terraform provider are `service`, `rbac_group_id` and `seat_tier`. Each is the sole attribute of its variant. `service` belongs to `organization_service`, `rbac_group_id` belongs to `rbac_group`, and `seat_tier` belongs to the variant also called `seat_tier`. All three variants are defined under `items.source` as well as `items.scope` in the `anthropic_beta_effective_spend_limits` data source.

```text
items.source.organization_service.service   (String)
items.source.rbac_group.rbac_group_id       (String)
items.source.seat_tier.seat_tier            (String)
```